# How to take your team's Claude Cowork skills to the whole organization

These steps suit a team in a larger company that has useful Claude Cowork skills and wants colleagues to have them.

1. **Pick the skills that have earned a place.** Look for two or three that you and your teammates rely on most. Good candidates have been through evals and work on several people's use cases, not only the author's.

2. **Bundle them into a plugin.** A plugin packages skills together, which is the efficient way to scale them across a team.

3. **Check the names.** Generic names can clash in the organization's plugins directory. A skill called "meeting-prep" may collide with three other meeting-prep skills, whereas "sales-customer-renewal-prep" won't. Apply the same care to the plugin's own name.

4. **Run the evals.** The eval loop is the gate for this publish and for every later one. When the cases you care about fail to hold up after a change, do not push that version to everyone.

5. **Find out what your admin has set up.** Some organizations run a private marketplace, meaning an admin-managed catalog of company-approved plugins, and have a clear owner for it. Others have not set one up yet. If you can't name the person who could get a plugin onto the marketplace, finding that person is your next task.

6. **Hand the plugin over.** Bring it to the marketplace owner, who may be a team lead, someone in enablement or operations, or IT. That person does the publishing.